Looking at a full scanned page, Amara, a museum registrar, doubts that anyone could place text precisely on the thin lines of her object intake form from a rough guess. She asks how Claude improves on its first estimate.

The pdf skill's FORMS.md, in the anthropics/skills repository, has a step for this in Approach B, its visual method for scanned or image-based PDFs. The step is zoom refinement, and FORMS.md marks it as critical for accuracy. For each field, Claude crops a region around the estimated position with ImageMagick and examines the crop for precise coordinates:

```bash
magick <page_image> -crop <width>x<height>+<x>+<y> +repage <crop_output.png>
```

For a "Name" field estimated around (100, 150), the example command is:

```bash
magick images_dir/page_1.png -crop 300x80+50+120 +repage crops/name_field.png
```

If the `magick` command isn't available, Claude tries `convert` with the same arguments.